`scheduled_task_id` on a Compliance API remote session (Claude Enterprise only) holds the ID of the Cowork scheduled task whose run started that session. Values use the prefix `trig_`, as in `trig_01HnRsTuVwXyZaBcDeFgHjK7`, and the task might no longer exist. The field is `null` when no task is recorded, even if a task did start or run in the session. A run that continues an existing session leaves it unchanged. The task's name and schedule appear in no session field, and the list endpoint offers no `scheduled_task_id` filter.